`/clear`, `/compact` and `/rewind` are the three Claude Code commands that Anthropic's webinar "Maximizing Value from Claude Code" presents for cutting the cost of long sessions.

```
/clear
/compact
/rewind
```

The webinar teaches when to use each of them. Its stated aim is that a user is never paying to re-send a task that has already been finished.